The `kms:ViaService` condition limits how the roles in an Enterprise Frontier Safeguards (EFS, beta) Amazon S3 setup use your bucket's key. It accompanies `kms:GenerateDataKey` and `kms:Decrypt` and names Amazon S3 in the bucket's region, so encryption and decryption happen only through Amazon S3, never by a role calling AWS KMS itself. Each KMS permission that the roles hold also applies to one key alone, the one the setup file creates for your bucket.